After porting his agent from TypeScript to Python, an engineer at a print shop notices that the binary file his tool returns no longer reaches Claude, and a warning shows up in the logs. The cause is a language difference in the Claude Agent SDK's resource blocks, the tool-result blocks that embed content identified by a URI. The Python SDK drops binary resources from the tool result and logs a warning, so `blob` is TypeScript only.

A resource block has these fields:

- `type`: `"resource"`
- `resource.uri`: a string identifier, in any URI scheme
- `resource.text`: the content, if it is text
- `resource.blob`: the content base64-encoded, if it is binary
- `resource.mimeType`: optional

A block provides `text` or `blob`, never both. He can keep the binary-producing custom tool in a TypeScript agent, while his text resources work in either language through `resource.text`.